**The `apify-generate-output-schema` skill**

`apify-generate-output-schema` is a skill in the Apify plugin for Claude that generates output schemas for an Apify Actor, a serverless cloud program. It works by analyzing the Actor's source code, and the schemas it produces are:

- `dataset_schema.json`
- `output_schema.json`
- `key_value_store_schema.json`

The plugin's listing says to use it when creating or updating Actor output schemas.